Background commands left running by an idle headless session can be stopped automatically once memory becomes critically low. In the Claude Agent SDK for TypeScript this is switched on through the environment, and it became available in release 0.3.340. The variable that enables it is `CLAUDE_CODE_ENABLE_BG_SHELL_PRESSURE_REAP`.